**True or false? Six claims about the Anthropic Python SDK**

**"Anything starting with `_` is off limits, including `_request_id`."** False. Underscore-prefixed properties, methods and modules of the SDK are private unless documented otherwise, but `_request_id`, the ID to quote when reporting a request to Anthropic, is public.

**"`_request_id` works on every object the SDK hands back."** False. Read it on the top-level object. On a nested object, or on a message built from a stream, the read raises `AttributeError`. Within `with client.messages.stream(...) as stream`, use `stream.request_id`.

**"An `except` clause for `APIConnectionError` also catches timeouts."** True. A timed-out request raises `APITimeoutError`, which subclasses `APIConnectionError`. The exception underneath an `APIConnectionError` is found in `__cause__`.

**"The tool runner makes a single API request for the whole loop."** False. With `runner = client.beta.messages.tool_runner(...)`, a beta-namespace helper, every iteration of `for message in runner:` sends a request. When a response calls one of the supplied tools, the runner calls it and returns the output to the model on the next iteration.

**"Batch results can be read once `.processing_status == 'ended'`."** True. That value marks a Message Batch as processed, and `client.messages.batches.results(batch_id)` then yields its entries. Test `entry.result.type == "succeeded"` on each one before touching `entry.result.message.content`.

**"Counting tokens needs a finished response."** False. This call counts them before any message is requested:

```python
count = client.messages.count_tokens(
    model="claude-opus-5-6",
    messages=[{"role": "user", "content": "Hello, world"}],
)
print(count.input_tokens)  # 10
```

The result exposes `input_tokens`, which is `10` in Anthropic's example for this prompt and model.